**What comes back to the coordinator, and do workers queue up?**

*Experienced with agent frameworks, new to Claude Managed Agents. When the lead agent hands out six tasks, do they run one after another, and does it receive every tool result the workers saw?*

The tasks run in parallel, and the coordinator receives only the reports. In a multiagent session of Claude Managed Agents (beta), every delegated piece gets its own thread, a context-isolated event stream that starts with a fresh context window. Those threads run side by side in the same container.

The pages and files that a subagent reads fill that subagent's context window. What returns to the coordinator, the agent that delegated the work, is each subagent's report. Six tasks add six reports, so the coordinator's context stays small.